# How to inspect, label and stop work items in a Claude API environment

These steps use the beta Environments Work endpoints of the Claude API, which manage the work items in an environment. Replace `{environment_id}` and `{work_id}` with your own identifiers.

**1. Check the queue.** Get Queue Statistics returns statistics about an environment's work queue.

```
GET /v1/environments/{environment_id}/work/stats
```

**2. List the items.** List Work Items shows the work items in the environment.

```
GET /v1/environments/{environment_id}/work
```

**3. Open one item.** Get Work Item retrieves detailed information about a specific work item.

```
GET /v1/environments/{environment_id}/work/{work_id}
```

**4. Change its metadata.** Update Work Item uses the same path with `POST` and applies merge semantics. The request object, `BetaSelfHostedWorkUpdateRequest`, has a `metadata` patch: a string value upserts a key, null deletes a key, and leaving the field out preserves the existing metadata. The patch below, whose key names are only examples, sets one key and removes another.

```
POST /v1/environments/{environment_id}/work/{work_id}
```

```json
{
  "metadata": {
    "owner": "build-team",
    "draft": null
  }
}
```

**5. Stop it.** Stop Work initiates either a graceful or a forced shutdown.

```
POST /v1/environments/{environment_id}/work/{work_id}/stop
```

The `BetaSelfHostedWorkStopRequest` object has one optional boolean, `force`, which defaults to false. To stop the work immediately, without graceful shutdown, set it to true:

```json
{
  "force": true
}
```